**SDK thread helper: recovered errors and surfaced errors**

The SDK thread helper, which drives message threads (beta) on Claude's Messages API, sorts thread errors into two groups.

| Error code | What the helper does |
| --- | --- |
| `thread_not_found` | Replays once |
| `thread_already_continued` | Replays once |
| `thread_continue_in_flight` | Replays once |
| `thread_fingerprint_mismatch` | Passes it to your code |
| `thread_unsupported_request` | Passes it to your code |

A replay applies when a continue request returns one of the first three codes. It is a new create request that carries the whole conversation.